Hoping to steer how Claude grades coffee beans, a roastery's developer writes a sample conversation and types out a model chain of reasoning for the assistant's turn, formatted like the reasoning blocks in real replies. The Claude API refuses it with a 400 `invalid_request_error`:

```text
messages.{i}.content.{j}.thinking.signature: Field required
```

A thinking block, which holds Claude's reasoning, comes from the API with a signature, and it can't be written by hand. The error means that a block arrived without its signature, as happens when code rebuilds a block and leaves that field out.

The typed-out block has to come out of the sample. Wherever the grading tool continues a real conversation, it sends back the block from the response. An empty block with a signature is still valid and goes back like any other.